Rosa is an operations manager, and the word "engineer" has never appeared on her business card. She has used Claude Cowork heavily in her job and has co-run a neighborhood professionals' group for years. She assumes that leading Claude events with Anthropic's backing is reserved for programmers.

That assumption is wrong for the Claude Community Ambassadors program, in which people build and lead the Claude community in their city. Anthropic states it plainly: "No developer title required." Two things are expected instead. Applicants should have meaningful experience with Claude Code or Claude Cowork, and they should have a track record of community involvement. Either product counts toward the first expectation. Rosa can describe her Claude Cowork use and her years with the group in the application, which asks about background and experience.